**Is the EFS profile ID a one-time setting?**

*I assumed that once Anthropic approved our whole-application user profile and the workspace had Enterprise Frontier Safeguards on, requests needed nothing extra. Or maybe the ID goes on the first call only?*

It goes on every request. On the whole-application path for Enterprise Frontier Safeguards (EFS) on Claude Platform, where one approved user profile covers your application, send that profile's ID in this header:

```
anthropic-user-profile-id: <your user profile ID>
```

The requests also have to go through the workspace that has EFS turned on. Because one profile covers the whole application, the header carries the same ID for all of your customers. Use that profile only with the key and bucket that you hold.